**My hook intercepts `ExitPlanMode` and I want to edit the plan. Same trick as rewriting any other tool's arguments?**

Check the call's input first. In a Claude Agent SDK hook, when an `ExitPlanMode` call's input has a `planFilePath` field, you change the plan by writing that file.

That differs from the general technique, in which a `PreToolUse` callback (the hook that runs before a tool call) returns `updatedInput` inside `hookSpecificOutput` to modify arguments, such as the `file_path` of a Write call. For the plan, have your callback look for `planFilePath` in the tool input, available as `input_data["tool_input"]` in Python or the `tool_input` property in TypeScript. When the field is present, write the revised plan to the file it names.